Ai-jen Poo, Co-founder and President of the National Domestic Workers Alliance (NDWA), argued in a Q&A with Anthropic about NDWA's Claude-based tool Ask Aya that community makes a different level of impact possible. In her words: "Being connected to a collective voice for your workforce leads to a different outcome for you individually and for the whole workforce than what you can negotiate on your own."